An engineering manager, Soo-jin, notices that a developer on her team has been studying Anthropic's example agent projects. Before the team leans on them further, she asks two questions: which license covers this code, and what kind of backing comes with it?

For the Claude Agent SDK demos in the anthropics/claude-agent-sdk-demos repository, the license is MIT. The code is sample code for demonstration purposes, and the demo applications are provided as-is. They are intended for local development only and should not be deployed to production or used at scale.

When something goes wrong, the place to turn depends on the problem. Issues with a demo go to GitHub Issues, questions about the Claude Agent SDK itself go to the SDK documentation, and API questions go to Anthropic Support at https://support.anthropic.com.